An exhibitor services coordinator has a backlog: a sponsor swapped the people working its stand, two buyers want an appointment, and a partner's sign-up codes need attention. She wonders whether Claude can make such changes or can only read records.

The RainFocus connector for Claude lists several write capabilities. They include updating exhibitor and booth records, including staff assignments; creating and managing meetings and adding participants; creating and updating accounts; and managing registration codes. The connector can also check availability for meeting programs, which is useful before she books the buyers. One condition applies: a RainFocus admin enables write actions individually, tool by tool, so that Claude gets only the write access a use case needs. Her first step is to ask her admin which write actions are enabled.